Picture a background worker that calls the Claude API around the clock using a personal key from the engineer who built it. The day that engineer leaves the organization, the key stops and the worker's requests fail. Shared and unattended workloads that must authenticate with a key can avoid this by using a Developer API key that one person's departure doesn't break. An organization admin, the only role able to do so, creates it for the workload as a service account key.